An orchestra's librarian has added the sheet-music catalog as a connector but hasn't signed in yet. Meanwhile the developer's homemade alert, which fires on any status of 400 or above, keeps paging him about `401`.

In a Claude Enterprise MCP tunnel, the `mcp-proxy` container logs `request completed` with the MCP server's response in `status`, and a `401` before sign-in is normal. What counts is the line for the test tool call, made after the librarian clicks **Connect**. On Helm, run this within 2 minutes of that call:

```bash
kubectl -n mcp-tunnel logs -l app.kubernetes.io/component=gateway \
  -c mcp-proxy --prefix --tail=-1 --since=2m | grep "request completed"
```

On the line with the connector's hostname in `request_host`, `200` or `202` means success. If the call has no line, or has any other status, find where the request failed: connection first, then TLS handshake, then routing.